Diego, a student interning at a game studio, has been told to try out a sample project that summarizes crash reports each morning. He wants to know what to install and which accounts to request before he starts, so that setup does not stall halfway.

The Sentry triage quickstart for Claude Managed Agents (`managed-agents/sentry` in anthropics/claude-quickstarts) lists these requirements: Claude Code, uv, the `ant` CLI at version 2.0 or later, and `jq`. The CLI installs with Homebrew:

```bash
brew install anthropics/tap/ant
```

Diego also needs Anthropic authentication, either by running `ant auth login` once or by putting `ANTHROPIC_API_KEY` in `.env`. The last item is the one to request from the studio: a Sentry account with access to the organization and the project that the agent will triage.